Before a chargeback goes out, you can test whether a Claude Enterprise report by project and project tag accounts for all of the period's cost. Sum `amount` (`Amount` in C# and Go) across every row on every page. Next, repeat the Usage and Cost Analytics API request without `claude_project_id` and without `tags.claude_project[cost_code]`, which yields one total row for the range. A difference in the last few decimal places is rounding, and a larger gap needs investigating. Both groupings are in beta.